**The Develop area of the Zoom App Marketplace portal**

Develop is an area of the Zoom App Marketplace developer portal, the site where Zoom apps are created, configured and published. According to the Marketplace reference in the Zoom plugin, a partner-built Claude plugin in Anthropic's `knowledge-work-plugins` repository, it has three parts. **Build App** creates new apps, **Manage** edits existing apps, and **Logs** shows API and webhook logs.